**I'm writing my first Claude Code hook script. What should I watch out for security-wise?**

Command hooks in Claude Code run with your full user permissions, so five habits are worth building in from the start:

- **Validate and sanitize inputs.** The hook receives data about the event, and you shouldn't trust it blindly.
- **Quote every shell variable.** Write `"$VAR"`, never plain `$VAR`.
- **Block path traversal.** Look for `..` in any file path you are handed.
- **Use absolute paths.** Point to scripts by their full path.
- **Skip sensitive files.** Stay away from `.env`, `.git/`, keys, and the like.

For example, a script that pulls a file path out of its input should check it for `..`, ignore it if it names `.env`, and quote the variable wherever it is used.